`claude_file_text_extracted` is a Compliance API activity type recorded when text was extracted from a file that a user added and that file had a Microsoft Purview sensitivity label. Its `purview_sensitivity_labels` field is one of four shapes: Found, NotApplicable, Unreadable or NotChecked. The record does not name any file, because the original file is not kept. If the same file is also uploaded, the upload gets its own separate record.